Safety checklists produced by a climbing gym's staff tool should read the same sober way every time. Long ago the developer set numeric dials in each request to rein in the wording, and he is deciding which values to carry over from Claude Haiku 4.5 to Claude Haiku 5.5.

None of them carry over. Those dials are the sampling parameters `temperature`, `top_p`, and `top_k`. On Claude Haiku 5.5, omit all three from Messages API requests and guide the model's behavior with prompting instead. The request states the wanted style in words:

```json
{
  "model": "claude-haiku-5-5",
  "max_tokens": 16000,
  "messages": [{
    "role": "user",
    "content": "Write the opening checklist for the rope wall. Use short numbered steps, plain wording, and no jokes."
  }]
}
```

Any shared helper code that fills in one of the three parameters by default needs the same cleanup.